A graduate student in combinatorics has his problem typed up in a file. He wants to start a long attempt on it in Claude Code, with a limit on rounds and the working files in a folder he picks. The siege skill of Anthropic's math-proof plugin is invoked in this form:

```
/math-proof:siege [NAME=value settings] <the problem, stated in full, or the path of a file holding it>
```

Settings come first as `NAME=value` tokens, and the problem follows as full text or as a file path. The skill's argument hint also allows `DIR=run-directory`, which names the run directory where the run keeps its files. He could type:

```
/math-proof:siege MAX_ROUNDS=8 DIR=run-directory problem.md
```

`MAX_ROUNDS` caps the number of rounds. Without `DIR`, the run directory defaults to `./math-proof-run` under the current directory.